Claude for Word, the Microsoft Word add-in for Pro, Max, Team, and Enterprise plans, has its inputs and outputs deleted on the backend within 30 days of receipt or generation. Exceptions to that period are outlined in Anthropic's privacy article "How long do you store my organization's data?". After deletion, data stays cached for a number of hours, which lets users access context in documents that they closed recently.